Marcus works days as a paralegal and studies Civil Procedure at night. He has four old finals from his professor, but one was open-book, and his own final will be closed-book. He wonders how far the old papers still apply.

The exam-forecast skill of the law-student plugin, in Anthropic's claude-for-legal repository, builds its forecast by combining the pattern analysis of past exams with the current syllabus. Below the required header and title, its template states how much evidence stands behind it:

```markdown
**Past exams analyzed:** [N]
**Sample confidence:** [thin (<3) / moderate (3-5) / strong (6+)]
**Caveats:** [e.g., "one of the past exams was an open-book final; your upcoming is closed-book. Pattern transfer is partial."]
```

Marcus would read the exam count, the confidence rating and then a caveat like that one, telling him that patterns from the open-book paper carry over only in part.